The token endpoint for signing in with Claude (beta) has no CORS support. That limit decides the setup for an app that runs only in a browser: add a back end, which is a server that you run, and register the app as a confidential client. The Claude Console does list browsers under **Public client**, but that listing shouldn't guide the choice for a browser-only app.